`event.delta.text` is where the Anthropic Python SDK places each new piece of a text block in a Claude API stream. It is read from `content_block_delta` events whose `event.delta.type` is `"text_delta"`. The text block was announced beforehand by a `content_block_start` event in which `event.content_block.type` is `"text"`.

```python
with client.messages.stream(
    model="claude-opus-5-6",
    max_tokens=64000,
    messages=[{"role": "user", "content": "Explain photosynthesis"}]
) as stream:
    for event in stream:
        if event.type == "content_block_start" and event.content_block.type == "text":
            print("\n[Response:]")
        elif event.type == "content_block_delta" and event.delta.type == "text_delta":
            print(event.delta.text, end="", flush=True)
```